Farid runs operations for a bakery chain on StoreConnect, and two jobs landed this week. A new branch needs its tills and printing set up, and the product catalog needs tidying. He wonders whether these count as one kind of work.

The StoreConnect Agent Skills plugin for Claude splits them between two specialist agents. The branch goes to `sc-pos-developer`, which configures and extends StoreConnect POS (point of sale), including outlets, registers, payments, fulfillment, layouts, views, actions, printing, sync and hardware.

The catalog belongs to `sc-salesforce-manager`. That agent manages StoreConnect records and relationships, working through connected StoreConnect tools or Salesforce data tooling, and it is meant for store content, catalog, theme and configuration data operations. Farid can sort later requests the same way, sending point-of-sale work to the first agent and data operations to the second.